A Business Associate Agreement (BAA) with Anthropic, combined with a Legacy Zero Data Retention (ZDR) arrangement, adds a step for an organization that already has access to Enterprise Frontier Safeguards (EFS). On Claude Models on Google Cloud (Anthropic managed), where EFS is in beta, the Claude Console displays a required checkbox about protected health information (PHI) every time that organization turns on EFS for a workspace. EFS isn't covered under the BAA, and PHI must not be sent to a workspace that uses it.